**Typo in a tool description. Can I fix it for conversations already running on Claude Opus 5.5?**

Don't edit the `tools` parameter to do it. Rewording a tool is a change to `tools`, just as adding or removing one is. Claude Opus 5.5 has preserved thinking, and `tools` belongs to the prefix (the content before a thinking block) that the Claude API's prefix check compares. Altering it invalidates the thinking already in the conversation.

For a conversation in progress, keep sending the same `tools` copy, and add or remove tools in a system message instead. The same fix applies when an MCP server connects mid-conversation and your app gains new tools.